The amendment-history skill in Anthropic's claude-for-legal commercial-legal plugin describes two integrations, both marked "coming soon". With a connected CLM (contract lifecycle management) system, it would search by counterparty name or agreement title and order documents by the execution dates in record metadata. With a connected document repository, it would search by counterparty name or filename for patterns like "Amendment", "Addendum" or "First Amendment", then sort by file date or filename numbering.